**Refining requirements before coding begins**

To explore requirements and design ahead of implementation, a Claude Code user with the Superpowers plugin can hold a Socratic brainstorming session, whose purpose is to refine requirements before any coding starts. Superpowers uses slash commands to invoke its skills, and the one that its Claude marketplace page names for this stage of work is the following:

```
/brainstorming
```